**Checklist: what to settle before your first Claude deployment in Microsoft Foundry**

Work through these five items before you select **Deploy** in the Foundry portal at ai.azure.com.

- [ ] **A resource in a suitable region.** A Foundry resource holds security and billing configuration for your deployments. Create one or select an existing one, and confirm that its Azure region is one where your model is available. Creating a Foundry project is another route, since it creates a resource for you.
- [ ] **Network access.** If access to the resource should be restricted at the network level, add the resource to a private network (Azure Virtual Network).
- [ ] **The hosting that your model allows.** Foundry has two hosting options, Hosted on Azure and Hosted on Anthropic, named for the infrastructure where inference runs. Claude Opus 5.6 (`claude-opus-5-6`) is offered only as hosted on Anthropic, and it carries a data retention requirement that you should check before deploying. Pick a model hosted on Azure if you need Azure hosting or a US Data Zone deployment.
- [ ] **Region scope.** The choices are **Global** and **Data Zone**. **Data Zone** is open only to deployments hosted on Azure. It produces a US Data Zone Standard deployment, which keeps inference within the United States. Claude Opus 5.6 therefore cannot use it.
- [ ] **Marketplace terms.** The first Claude deployment asks you to review the Azure Marketplace terms and select an industry. Selecting **Agree and Proceed** accepts the terms and subscribes you to the Azure Marketplace offer.